**What does the Aiven plugin in the Claude plugin marketplace actually let me do?**

The Aiven plugin, listed in the Claude plugin marketplace on claude.com, is for deploying managed services through Aiven. Its listing names PostgreSQL (also written "pg"), Kafka, OpenSearch and ClickHouse, and it extends the offer to other databases, streaming and apps. The list of four is therefore not the full range, although those are the only services that the listing's description names. In its own words, the plugin lets you "Easily deploy managed PostgreSQL, Kafka, OpenSearch, Clickhouse, and other databases, streaming, and apps through Aiven." The marketplace page for the plugin has an "Add to Claude" button.